An immunologist wants help brainstorming her next project, but she doubts that generic suggestions will fit her skills or her two-year timeline.

The Intuition Pumps workflow in the scientific-problem-selection skill, part of Anthropic's Bio-Research plugin, addresses this by gathering context first. Phase 1 is a set of discovery questions lasting 5-10 minutes, before any intuition pumps (the skill's idea-generating prompts) are used. The skill tells Claude to ask about her general research field. It has Claude ask what excites her most about science: building new tools or technologies, discovering fundamental principles, solving practical problems, or understanding dynamic processes. Claude should also ask about existing strengths, such as specific techniques, computational skills, access to unique systems or models, and domain expertise. Questions on constraints cover her time horizon, her available resources, and whether the project must connect to existing work.